A technical writing manager wants to see how many Markdown artifacts one writer created and shared on a given day. She is about to try the word "markdown", the word "yes" and the writer's email address as filter values.

Get Artifact Activity, the beta Claude API endpoint `GET /v1/organizations/analytics/artifacts`, expects specific value forms in `filter[]`. The `artifact_type` dimension takes a canonical artifact MIME type, such as `text/markdown`, or the value `other`. The `is_shared` dimension takes `true` or `false`. The `user_id` dimension takes a tagged user id beginning `user_`, as emitted in responses; a query with `group_by[]=user_id` breaks results out by those ids. With the writer's tagged id in `USER_ID` and a key that has the `read:analytics` scope:

```bash
curl -G https://api.anthropic.com/v1/organizations/analytics/artifacts \
    -H "Authorization: Bearer $ANTHROPIC_API_KEY" \
    -d 'date=2026-09-01' \
    -d 'filter[]=artifact_type:text/markdown' \
    -d 'filter[]=is_shared:true' \
    -d "filter[]=user_id:$USER_ID"
```